The Data Analyst plugin in Anthropic's anthropics/knowledge-work-plugins repository is meant to turn Claude into a data analyst collaborator. In that role Claude helps the user with five kinds of work: exploring datasets, writing optimized SQL, building visualizations, creating interactive dashboards, and validating analyses before they are shared with stakeholders.